**Claude says it's disabled in a channel, but I can't find any "Enable Claude Tag in this channel" switch. The Slack page only has one toggle. What now?**

Your Claude Tag **Slack** page uses a single **Respond in channels** switch in place of per-channel switches. In that layout, the reply "Claude is disabled in this channel" has two possible causes: **Respond in channels** is off, or the channel's workspace has been switched off on its own. As an Owner or a Claude Tag admin, open `claude.ai/admin-settings/claude-tag`, go to the **Channels** tab under **Claude's access**, select the **Slack** row, and check that **Respond in channels** is on. Then mention Claude in the channel. Getting a reply means the fix worked.